**How to update webhooks and API integrations for the latest version of Claude Security**

The earlier version of Claude Security is retired, according to a Claude changelog entry dated November 23, 2026. It can't be opened and no scans can be started there. For Claude Enterprise organizations whose projects moved to the latest version, three integration tasks follow.

**1. Update receivers that check signatures.** A receiver is the system on your side that accepts a webhook's messages. Every webhook other than a Slack webhook gets a new signing secret and a new signature format in the latest version. If a receiver checks signatures, update it for both changes. A signature-checking receiver that isn't updated will have its messages dropped. Slack webhooks are the exception and don't get the new secret or format.

**2. Create organization-wide webhooks again.** These webhooks were not copied during the move. An organization owner has to create them again on the Webhooks page, so a team that relied on one should ask an owner to do this.

**3. Replace stored IDs.** Moved projects have new IDs in the API, and so do moved findings. Look through scripts and other tools for project or finding IDs saved from the earlier version, and replace them with the new values.

Steps 1 and 2 address different problems. The first covers a change in how non-Slack webhook messages are signed, and the second covers webhooks that are absent from the latest version until an owner creates them.